After a veterinary scheduling assistant finishes the hard part of a booking, it passes the conversation to Claude Haiku 5.5 for confirmations. The developer can pick the first model freely and wants Claude Haiku 5.5 to inherit its reasoning.

Preserved thinking on the Claude API allows this for some pairs. Replayed `thinking` blocks go through a model check, and Claude Haiku 5.5 passes blocks from Claude Sonnet 5, Claude Opus 4.8, Claude Haiku 4.5 and earlier models. It cannot read blocks from Claude Sonnet 5.5, Claude Opus 5, Claude Opus 5.5, or any Claude Fable or Claude Mythos model.

An unreadable block is dropped with the reason `model_binding_mismatch`. The call returns 200 in both `prefix_mismatch_behavior` modes, `"error"` and `"drop_block"`, so status codes won't reveal the loss. Starting on Claude Sonnet 5 keeps the reasoning; starting on Claude Sonnet 5.5 loses it for that request.